Cowork "helps teams do work at a scale that was hard to justify before," Thomson Reuters CTO Joel Hron told Anthropic. His example was teams producing survey-based insights, who can now tailor analyses and client-ready materials to different audiences far more efficiently because Cowork helps parallelize effort that used to be manual. Hron said the company was starting to experience such shifts in engineering with Claude Code, and that Cowork has the potential to drive similar change elsewhere in the business.